**Three views of integration in Anthropic's Code Modernization Playbook**

When Anthropic's Code Modernization Playbook explains how to choose an agentic coding solution for legacy systems, the idea of connecting to other tools appears in three ways. They differ in scope and in what is expected.

| View | What it covers | What the playbook expects |
|---|---|---|
| Development toolchain | Version control systems, testing frameworks, build tools, deployment pipelines | They work naturally with AI assistance and require no changes to established processes |
| Software delivery lifecycle | Project management systems, testing platforms, monitoring systems | AI assistance enhances existing workflows rather than disrupting them |
| Technical component | Connections to many tools | Connections are made through open standards like the Model Context Protocol (MCP) |

The first view is stated as a requirement: agentic coding solutions must integrate with the workflows and toolchains that a team already has.

The second view is wider. The playbook says integration extends beyond development tools to the entire software delivery lifecycle, which brings project management and monitoring systems into scope. Testing appears in both views, as testing frameworks in the toolchain and as testing platforms in the lifecycle.

The third view comes from the playbook's discussion of advanced features. There, the ability to connect to many tools through open standards such as MCP is one of three essential technical components of an effective solution. The other two are memory systems, which maintain context across long-running projects, and function capabilities, which execute complex transformations. The playbook says the three components work together toward successful modernization outcomes.